**Q: We rotate API keys and remove old accounts fairly often. In Anthropic's beta memory stores API, could the record of who made a change end up pointing at a key or user that doesn't exist any more?**

Yes, it could. The type that identifies who performed an operation, `BetaManagedAgentsActor`, is recorded at the moment the operation happens, and Anthropic's beta API does not update it afterwards. Its ID may therefore refer to a user, service account, API key or session that has since been deleted.

An actor naming an API key that you later deleted still carries that key's ID, for example. Read the actor as a statement of who acted at the time, and don't assume that its ID matches something that still exists.